**Q: We're retiring a Slack workspace. Can my offboarding script disconnect it from Claude Tag, remove its Bundle and adjust the spend limit through the API?**

None of those three steps is available through the Claude Tag API (beta, Claude Enterprise organizations only). They are done in claude.ai:

- Connecting or disconnecting a Slack workspace or an Enterprise Grid
- Deleting a Claude Tag Bundle
- Managing Claude Tag spend limits

The API does manage Claude Tag in Slack, and it has `DELETE` endpoints for keys with the `write:claude_tag` scope, but deleting the Bundle itself isn't among the things it does. Plan your offboarding runbook with a manual step in which someone handles these tasks in claude.ai.